One cause of initialization error 7 (Invalid_Parameter) in a Linux app using the Zoom Video SDK is an absent config file in the user's home directory. The troubleshooting guide in the Zoom plugin for Claude says it has to be present and hold the line `system.audio.type=default` under a `[General]` header, as shown below. Its path is `~/.config/zoomus.conf`.

```
[General]
system.audio.type=default
```